A platform lead at a games studio wants Claude to read repositories and pull requests for her producers, but never touch CI workflows or change anything.

In Claude Desktop on third-party inference, the local GitHub connector (the built-in github-mcp-server) has three `managedMcpServers` entry fields for this, from broadest to most specific. `readOnly` removes every write tool from the server, so Claude never sees them. `toolsets` picks which tool groups are registered, which lets her expose repositories and pull requests without the Actions tools. `toolPolicy` locks the approval state of individual tools.

```json
{
  "name": "GitHub",
  "server": "github",
  "clientId": "OAUTH_APP_CLIENT_ID_FROM_STEP_1",
  "toolsets": "context,repos,issues,pull_requests",
  "readOnly": true
}
```

The remote connector, hosted by GitHub, offers only per-tool `toolPolicy`, so `readOnly` and `toolsets` are reasons to choose the local one.